**I'm new to Anthropic's Small Business plugin. Where does the tax-season-organizer skill get its estimated tax math, and will my accountant be able to see what it assumed?**

The math comes from a reference file inside the skill called `calculation-assumptions.md`, kept in the GitHub repository anthropics/knowledge-work-plugins at `small-business/skills/tax-season-organizer/reference/calculation-assumptions.md`. It documents the formulas and assumptions used for quarterly estimated tax calculations. Your accountant should be able to see them, because the file instructs Claude to "Always surface these assumptions in the output so the accountant can adjust." Keep in mind that the plugin says it does not provide financial, tax, legal, or HR advice, and that outputs should be reviewed by you and, where appropriate, a qualified professional before use.